`claude update` is the fix for one kind of prompt injection warning in Claude Code. It applies when Claude warns about a suspected injection, or refuses a request because of one, and the text it names is context that Claude Code adds to the conversation automatically rather than file or web content. Update, then retry. If the warning comes back after the update, report it instead of pasting the flagged content into the prompt again. Before v2.1.201, Sonnet 5 refused some requests in the same way.